Kenji maintains his company's LLM gateway, and he has just traced a stuck conversation to it. The provider was answering with an error about an earlier thinking block, and the gateway was returning a different status code and error body to the app. The affected engineer asks whether she has to abandon the conversation and rebuild her context from scratch.

She doesn't. In Claude Desktop on third-party (3P), a conversation that fails on every message for this reason recovers when the gateway is corrected. Kenji's job is to make the gateway forward the provider's error unchanged, with the same status code and the same error body. After that, the engineer's next message in that same conversation goes through. This applies where the provider says a thinking block is `bound to a different conversation` or has an invalid signature.